Listing runs and their results in a Kolena document workflow is done from Claude with `kolena_list_runs` and `kolena_list_run_results`, while `kolena_get_run` gets a run. On the document side, `kolena_create_upload_target` creates an upload target and `kolena_download_run_documents` downloads a run's documents. These five are the document and run tools of the Kolena connector in the Claude marketplace.